Tomasz, a backend engineer at a publishing company, marked a long manuscript for reuse in his calls to Claude on Amazon Bedrock. He ran a single test request, saw that it was no quicker than usual, and concluded that his change had failed.

One request cannot show the effect, because prompt caching works in two phases. A cache point is the marker, `{"cachePoint": {"type": "default"}}`, that tells Claude where the cacheable content ends. On the initial request, Claude processes all of the content and writes the work done up to that cache point into the cache. On follow-up requests, Claude reads the stored work from the cache instead of processing the manuscript again.

To see the gain, Tomasz should send a second request within 5 minutes, with content before the cache point identical to the first. The first call writes, and the second call reads.